**Outdated tooling and failing list or marking samples**

Before examining roles, terms or error codes, a platform offering Enterprise Frontier Safeguards (EFS) on Claude Platform should check how old its tooling is. The sample code for getting the eligibility list and for marking a customer as eligible depends on the newest release. Update to the latest client SDK, or the latest `ant` CLI if you work from the command line, and continue troubleshooting from there.